An engineer leaving a crop-monitoring startup is writing handover notes. One item covers the signing certificate behind claude.ai's connection to the field-sensor server, and the draft says only "swap it in its last week."

That timing is too late for a Claude Enterprise MCP tunnel that uses the "Your own CA" option. The certificate authority (CA) for this option is created by an OpenSSL command with `-days 1825`, so it lasts 5 years. You replace it more than 90 days before it expires, which means the real deadline falls well ahead of the expiry date.

A better note records when `ca.crt` expires, counts back 90 days from that date, and schedules the replacement for some point before the result. It also says where `ca.key` is kept, since the install moved it to the team's secrets manager.